**Seeing what a worker would delete without deleting it**

Reading a list of would-be deletions is a low-risk way to judge whether a self-hosted Claude Managed Agents (beta) worker removes the right files from a memory store. The worker can run every check it normally applies before a deletion, log the outcome and leave the stored files in place. Once the log looks right, the operator can move to `"enabled"`. On `EnvironmentWorker` this mode is the delete-propagation value `"log_only"`, or `environments.MemorySyncDeletionsLogOnly` in Go.

```python
EnvironmentWorker(client, workdir="/workspace", memory_sync_deletions="log_only")
```